An open-source contributor, Devraj, has no Anthropic account set up and no agent created, yet he has edited the server of the copilot-kit-ag-ui demo in Anthropic's claude-quickstarts repository and wants to see it run.

He can test most of it anyway. The demo's `verify` skill, a set of Claude Code instructions for checking changes, says that with stub IDs the server boots and serves everything except a live agent turn. Placeholder values stand in for the API key and for the three variables that identify the agent:

```sh
npm install && npm run build
ANTHROPIC_API_KEY=sk-ant-test ANTHROPIC_ENVIRONMENT_ID=env_x \
  ANTHROPIC_AGENT_ID=agent_x ANTHROPIC_AGENT_VERSION=1 PORT=8799 npm start
```

The server then listens on port 8799, where Devraj can probe its routes. What he cannot get in this mode is a live turn from the finance assistant, which needs real credentials and a provisioned agent.